Claude Tag (beta) restricts a user's personal connectors, like their calendar or drive, so that nobody but that user can use them. The restriction does not make the output private. Anthropic's September 24, 2026 changelog entry states that anything Claude posts is visible to everyone in the Slack channel, which includes responses built from information in a user's own connectors.